**Got a concrete example of AI missing something in a data analysis and a better prompt fixing it?**

Claude Academy's Claude 101 course has one. Rio, program director at Valley Veterans Services, tests AI on last quarter's job training data, which he had already analyzed himself. The AI correctly identifies the correlation between program attendance and job placement, but it misses a critical insight about a combined housing assistance and job placement program. Rio spots the gap by checking against his own records. He asks the AI to try again and pay special attention to program type, and this time it catches its mistake. He notes that in future quarters his prompt must explicitly ask the AI to consider program type.